The players of an indie game studio ask for help in many places. Some write in the community chat server, some send direct messages on social media, and others email. Devon, the studio's community manager, wants to know whether one automated support assistant could be placed where those players already are.

The Claude marketplace listing for the Quickchat AI plugin names seven places where a customer support AI Agent can go live: the user's own site, WhatsApp, Discord, Telegram, Instagram, Slack or email. Devon can compare the studio's channels against that list, and Discord, Instagram and email all appear on it. The listing describes the order of work as building the AI Agent from the website, trying it with a real customer question, and then putting it live on the site or one of the other named channels.